**Will my workflow run fail the moment it needs a 65th concurrent thread?**

No, that limit makes the run wait. In a Claude Managed Agents (beta) dynamic workflow run, once 64 threads are working at once, the run creates no more until one finishes. That 64 is today's figure, and the API doesn't promise it.

The limit that does end a run is the lifetime one. A run that goes over the server's limit on threads across its whole life ends with `result.error.type: "thread_limit_error"`. The stated figure is 1,000, but a run's thread count might still pass 1,000, so don't treat it as an exact cutoff. Both limits are set by the server and can't be configured.